Port 443 is the one to look at when a firewall might be blocking the WebSocket connections of a streaming voice assistant. Timeouts, interrupted streams and connection errors also call for ruling out an unstable internet connection, switching off any VPN or proxy for a while, and comparing usage on the ElevenLabs dashboard against API rate limits. For problems that persist, status.elevenlabs.io, the ElevenLabs Status page, carries service updates. This checklist belongs to the ElevenLabs <> Claude cookbook in Anthropic's claude-cookbooks repository.